Tearing down a Managed Agents (beta) test setup shows how removal varies by resource. The environment, session, vault, credential and memory store can each be deleted or archived. A session resource, file, skill or memory can only be deleted. The agent and any session thread cannot be deleted at all, which leaves `archive` as their single removal method. For the agent that step is permanent, since there is no way to unarchive it.